**Four mistaken beliefs about Claude keys in `limited` sandboxes**

Each belief below concerns Claude Managed Agents (beta) and code that calls the Claude API from a `limited` cloud sandbox. The *session's organization* runs the session. A *trusted organization* is one that an admin has listed so that its API keys and access tokens work in your sandboxes.

**"Keys in a vault can stay."** Being saved as a vault credential earns no exemption. Keys from the session's organization and from trusted organizations are to be removed from vaults as well.

**"Trust covers every credential from that organization."** It covers API keys and access tokens, which the migration steps leave in place instead of handling them as another organization's. A Claude Code routine token is the exception: from a trusted organization, it still counts as another organization's key, and the call that triggers the routine has to move. Never test such a token, because a valid request to a `/v1/claude_code/routines/` URL starts a run.

**"Once an organization is trusted, its keys are settled."** They work, but a separate job should still move their calls out and remove them. The agent's tool settings, approvals and budget don't govern calls made with those credentials, and malicious sandbox code can send your data to a trusted organization.

**"Our own key is the safe substitute for an outside one."** An API key or access token from the session's organization escapes the same three controls when sandbox code uses it, so don't swap it in. Your organization's keys that are already present need their calls moved and then need removing too.